**Troubleshooting Claude in Chrome Workflows**

Claude in Chrome is the Chrome extension that lets Claude act on websites for you. The entries below cover scheduling, saving and approvals.

**A scheduled task did not run the browser workflow.**
A Claude in Chrome workflow scheduled through Claude Desktop works only while the computer is awake, with Claude Desktop and Chrome both open. Check those conditions first. Then look at the scheduled task: its text should contain your prompt plus a line asking Claude to use Claude in Chrome, and the task should be set to require your computer.

**You are on the classic side panel and want to save a prompt.**
The classic side panel uses shortcuts in place of skills. Find the shortcut icon beneath a prompt that worked and click it. The resulting shortcut can also be put on a schedule.

**Claude keeps asking before it visits a site you use often.**
Your permission mode determines whether Claude asks before visiting new sites. For websites you trust, grant site-level permissions. Claude can then work on those specific domains without repeated approvals.

**Claude clicked "send" or "submit" without checking with you.**
Approval for buttons such as "send," "publish," "post" and "submit" depends on two things: what you requested and which permission mode is active. The actions concerned include sending emails, posting to social media, submitting forms and messaging others on your behalf. If you want to review them first, state that in the prompt, and consider switching to Manually approve. The classic side panel calls this mode Ask before acting.